**A conversation about trying a new model on a Claude Managed Agents agent**

Two engineers were planning to move a support agent on Claude Managed Agents (beta) to Claude Opus 5.5.

"Should I start by retuning `max_tokens` and `thinking`?" the newer one asked.

"No. Managed Agents manages both, along with the conversation history, so they don't change for a new model. Put the time into prompts. Take the new model's prompting guide and draft changes to the system prompt, the skills and the messages we send."

"Then I update the agent?"

"Test on a copy first. It gets the new model, your drafts, the settings we pick and the advisor, which is the second model that an agent can consult. Run our typical tasks on both agents and compare results, cost and latency."

"Which settings do you mean?"

"The `model` field can hold `effort`, `speed` and `inference_geo` beside the model ID. Updating to a new model replaces the whole value, and whatever we leave out resets. Retrieve the agent, look at what's set, and send what we want to keep."

"Can I leave `effort` off and rely on the default I know from the Messages API?"

"I wouldn't. If the new model takes an effort level, a default level for it applies, and that level might not match its Messages API default. Pick the level again, beginning with the one recommended for the new model."

"Is there anything to watch while the copy runs?"

"The progress updates, since our interface shows them to users. On some models, Claude Opus 5.5 among them, longer text between tool calls might not reach the client. We'd get an `agent.thinking` event, which has no text, in place of an `agent.message`. Add a line to the prompt asking the agent to keep each update to a short sentence."